Two tickets reach a university department's help desk on the same day. A postdoc cannot switch on automatic review in Claude Science, and a graduate student cannot bring the Claude Science app work stored on her laptop into Claude. The technician wonders whether an admin touched either permission.

Both are organization settings, and the Compliance API logs their changes at `GET /v1/compliance/activities`, in the `updates` array of `ClaudeOrganizationSettingsUpdated` activities. For the postdoc's case, the technician looks for `claude_science_auto_review_enabled`, which tracks whether members may turn on Claude Science auto-review. For the student's, the type is `claude_science_saved_work_import_enabled`, which tracks whether members may add Claude Science app work saved on their computer to Claude.

Each entry may carry `previous_value` and `current_value`, booleans or null, that show the setting just before and just after the change.